A developer who wants to give a verdict server a public address for Anthropic to call needs a domain under their own control. Tunneling to the server through a service like ngrok won't work, since Anthropic's network policy blocks such services. For Inference hooks, available to Claude Enterprise organizations, this category is called reverse-tunnel hosts, and it is not supported for the endpoint URL.